The Claude API restrictions on limited sandboxes in Claude Managed Agents (beta) surface as 400, 403, or 404 errors on restricted calls from cloud sandboxes with `limited` networking. A Messages API call that uses a key from another Claude organization, such as your company's second one, returns a 403 with this message:

```text
Access restricted by network policy. Contact IT Administrator.
```

Many such calls, including this one, are still accepted before December 14, 2026.